"Building an AI-native revenue organization" is a guide that Anthropic published on September 15, 2026, listed under the product Claude Cowork. Its audience is revenue leaders, and its subject is how to roll out Claude across a sales organization. Three main topics run through it: the setup decisions involved, a rollout plan in three phases, and a framework for measuring ROI (return on investment).